**Why close-out notes survive the loss of a CMMS connector**

Technicians' free-text close-out notes sit in a field on each work order record, so they come through a maintenance export cleanly along with the rest of an asset's history. That matters for diagnosing a stopped machine without a live link to the CMMS, the plant's computerized maintenance management system. The notes are described as the highest-value input of Claude for Manufacturing's `breakdown-diagnosis` skill, and because they carry over, the skill says an export-only run leaves its core reasoning intact.